On collecting eval data for an agent, Anthropic's article "Don't let infrastructure slow down your agent build" gives three pieces of advice. Agree with the experts on a test case schema, the format that cases follow, because a schema improvised for the first five test cases often has to be redone later. Then give the team an approved channel for submitting test cases in that format. Finally, make sure that tests from historical data and handwritten expert test cases conform to one coherent test set.